`variant.JSON.Input.Raw()` gives the raw JSON string of a tool call's input in the Anthropic Go SDK, where `variant` is the `anthropic.ToolUseBlock` taken from a block in Claude's response. Convert the string to bytes and pass it to `json.Unmarshal` with a struct that has `json` tags. The field `block.Input` holds a `json.RawMessage` and is not the parsed value.

```go
switch variant := block.AsAny().(type) {
case anthropic.ToolUseBlock:
    var in struct {
        A int `json:"a"`
        B int `json:"b"`
    }
    if err := json.Unmarshal([]byte(variant.JSON.Input.Raw()), &in); err != nil {
        log.Fatal(err)
    }
}
```